**Q: What changed after Emergent gave Claude full access to virtual machines? Any numbers?**

Workflow length is the clearest number. According to Anthropic's case study on Emergent, which names no Claude version, projects could complete 100+ step workflows successfully, compared with 10-15 steps previously. The case study reports other gains too. Emergent's agents built full-stack applications with separate frontend and backend architectures. They handled complex features like WebSockets, real-time updates and payment processing. They also recovered from errors automatically by fixing their own mistakes.